**Q: `test-agent.md` in claude-agent-sdk-python: Markdown with a metadata header on top and the prompt below, correct?**

Correct. The file `.claude/agents/test-agent.md` in the anthropics/claude-agent-sdk-python repository is Markdown. It opens with front matter, a block of metadata fields set between two `---` lines, and that block holds `name`, `description` and `tools`. A Markdown body with the agent's instructions comes after it. The whole file reads:

```markdown
---
name: test-agent
description: A simple test agent for SDK testing
tools: Read
---

# Test Agent

You are a simple test agent. When asked a question, provide a brief, helpful answer.
```

Here the name is `test-agent` and the only tool listed is `Read`. The body tells the agent to answer briefly and helpfully when it is asked a question.